**Does differing from the recommended value always fail a control?**

No, the direction of the difference matters. On an automatic control in Claude Compliance API Security posture results, a value tighter than recommended passes and is reported as `exceeds_baseline`. An identical value passes as `matches_profile`. A value more permissive than recommended counts as a failure, appears as Failed on the Security posture page, and carries the status `review` with the rating `failed`. Avoid string matching on the word "review": the attestation state `review_due` belongs to a different field and is unrelated to that status.